**Adding compaction to a thread only when it gets long**

*Q: Can I leave compaction off at the start of a Claude message thread and add it, or lower the trigger, once the conversation grows?*

No, it has to be there from the create request. For threshold compaction on a message thread, send the `compact_20260112` edit plus the beta headers `message-threads-2026-08-12` and `compact-2026-01-12` on every request of the thread. These are fixed fields, so they must stay the same throughout, and that includes `trigger`, the input token threshold at which the summary is written.

While input tokens stay below the trigger, the thread works as usual. The edit must have `pause_after_compaction` set to `true` and no `instructions`, a form available on the Claude API, Claude Platform on AWS, and Claude in Microsoft Foundry.